**Q: Consolidated Claude spend over all our subsidiaries' child orgs. Collect one key from each child and add up the totals?**

There is a more direct route. The Usage and Cost Analytics API (beta), which reports an organization's historical token usage and cost, can report across the child organizations of a parent organization. To do that, authenticate with a key that meets two conditions: it has the `read:analytics` scope, and it was created at the parent organization level.

The level at which the key was made is the detail to check, so if someone hands you a `read:analytics` key for this report, confirm that it came from the parent. You then send it to the usual endpoints, `GET /v1/organizations/analytics/usage` for token and request counts and `GET /v1/organizations/analytics/cost` for cost in USD.